**I wrote a bunch of `Tool` types for Apple's on-device model. Do I need to rewrite them for Claude, and where would they run?**

No rewrite is needed. With the Claude for Foundation Models Swift package (beta, OS 27 betas), the framework's `tools:` array works unchanged. Keep your types conforming to `Tool` and hand them to `LanguageModelSession` along with a Claude model:

```swift
let model = ClaudeLanguageModel(name: .sonnet5, auth: auth)
let session = LanguageModelSession(model: model, tools: [FindRestaurantsTool()])
```

These are client-side tools: when Claude calls one, Apple's framework runs it on the device. In the example, `FindRestaurantsTool` is your own `Tool` type and `auth` is your chosen auth mode.